**Q: Which parts of my codebase get covered in a Claude API cost audit?**

Your request decides. With `/claude-api cost-optimize`, any files or directories you name become the scope. If you name nothing, the scope widens to every place the project calls the Claude API, which includes request builders, agent loops and batch jobs. Pointing the audit at your agent's directory therefore limits it to that directory, while an unqualified request to cut spend also takes in a nightly batch script elsewhere in the repository. The chosen scope is stated at the top of the report, alongside the quality bar and the baseline cost per task.